**`output.yuv` in the zoom-meeting-sdk-windows example**

`output.yuv` is the file where the raw video example of the Zoom plugin's zoom-meeting-sdk-windows skill stores frames received from the Zoom Meeting SDK for Windows. It is opened in binary append mode, and each frame's Y, U and V buffers are written in that order. The skill gives an `ffplay` command for watching the result as 1280x720 `yuv420p` raw video.

```cpp
std::ofstream outputFile("output.yuv", std::ios::binary | std::ios::app);
outputFile.write(data->GetYBuffer(), ySize);
outputFile.write(data->GetUBuffer(), uvSize);
outputFile.write(data->GetVBuffer(), uvSize);
outputFile.close();
```

```
ffplay -f rawvideo -pixel_format yuv420p -video_size 1280x720 output.yuv
```